A hospital contracts manager asks which of her supplier agreements let the buyer terminate for convenience. She wonders where the result will appear and how far she can rely on its quotes.

In the Contract Reasoning skill (`skills/contracts`) of Anthropic's experimental Claude for Healthcare plugin, both the plan and the answer arrive in chat. The session shows her the plan, waits for her go, and later composes the answer from verified findings. Each fact is backed by a quote that was substring-verified against the contract when it was inserted, meaning the exact text had to occur in the document.

The narrow exception is `judged` citations, used for non-contiguous evidence such as table cells. Those are model-attested with a recorded audit reference instead of substring-verified, and `citations.kind` records which type each citation is.